**How the Claude Cookbook evaluates a RAG system**

Retrieval augmented generation (RAG) fetches passages, called chunks, from a knowledge base and gives them to Claude as context for answering a question. The Claude Cookbook's RAG guide, published July 2, 2024, scores such a system with five metrics in two groups. Four of them judge retrieval alone: Precision, Recall, F1 Score and Mean Reciprocal Rank (MRR). The fifth, End-to-End Accuracy, judges the whole pipeline, from retrieval through to the generated answer.

Both groups draw on one dataset of 100 items, kept at `evaluation/docs_evaluation_dataset.json`. Every item has the same four fields:

- `id` identifies the item, for example `efc09699`.
- `question` is the query put to the system.
- `correct_chunks` lists the documentation URLs, each with a section anchor, that retrieval is expected to return.
- `correct_answer` is the ground truth answer.

The retrieval metrics compare the links that came back with `correct_chunks`. End-to-End Accuracy uses `correct_answer` instead, and its formula is a simple ratio:

End-to-End Accuracy = Number of Correct Answers / Total Number of Questions

Whether an answer counts as correct is decided by an LLM-as-judge, meaning a language model that grades another model's output. The guide names Claude Sonnet 5.5 for this role. The judge works from the question and the ground truth answer and rules on the generated answer. If it accepts 75 of the 100 answers, End-to-End Accuracy is 75%.

The headline results printed in the guide (71% rising to 81% End-to-End Accuracy) came from a recorded run that used Claude 3 Haiku for generation and Claude 3.5 Sonnet as the judge, so a re-run on current models should be expected to give different absolute values.